**Why did Spotify start automating code maintenance in the first place?**

Its code was outgrowing its engineers. Niklas Gustavsson, Spotify's Chief Architect and VP of Engineering, said in an Office Hours interview with Boris Cherny that 5 or 6 years earlier, Spotify had identified that its code base was growing about seven times faster than the number of engineers it had to support it. For a company with many ideas it wanted to ship to users, he said, being bogged down by maintenance was not a good place to be. Spotify therefore tried to automate as much maintenance as possible. Much of it was dull work: migrating to the latest Java version, updating libraries, and moving from one API to another across all the code.